**A researcher says her Claude Science session queried a connector, but the Compliance API transcript shows a long script with no such call and no returned data. Who's wrong?**

Possibly nobody. Claude Science calls connectors (MCP servers) from code inside a `repl` `tool_use` block's `input`. The local session messages endpoint (Claude Enterprise) cuts that input at 10,000 bytes by default, so a long script can end before the connector call appears. Check whether the block has `"truncated": true`, then refetch with `tool_use_input_max_bytes=-1`, which returns up to the server maximum of about 1 MiB. Pass it for Claude Science sessions routinely.

The missing data has a separate explanation: connector output shows up in the matching `tool_result` only where the code printed it.